Suppose one of the people at the top of the Model Context Protocol (MCP) project can no longer serve and cannot even send a message saying so. A contributor named Wei, following the project closely, asks what officially starts the search for a replacement.

SEP-2085 (created 2025-12-05, Final) defines two triggers for Lead Maintainer succession, which applies when a Lead Maintainer leaves the role for any reason. The normal trigger is the departing Lead Maintainer's written notice. If that person is unable to provide notice, the process begins instead upon a determination that they are unable to continue serving. That determination is made by the remaining Lead Maintainer or Lead Maintainers, or by the Core Maintainers.

In Wei's scenario the second path applies, so the process does not stall for lack of notice. SEP-2085 records the design as accepted, without later changes.